To keep Claude from locking the editor groups where it opens in VS Code, the Claude Code extension offers `claudeCode.lockEditorGroups`, which arrived in release 2.1.274 on September 17, 2026. Window reloads were addressed in that release as well: a step cut off by a reload began to be continued, with a label in the chat. Anyone who doesn't want that continuation can switch it off with the setting named Claude Code: Continue After Reload.